Roughly 2,500 users, more than half of them outside engineering, is the adoption figure that Anthropic's June 25, 2026 Q&A reports for one tool at Cox Communications. Eric Pace, the company's Head of AI, said Cox was on its way to that number and that the count was still climbing. He described many of the users as business folks building their own agents, and the tool they were using was Claude Code.